`GET /v1/organizations/invites`, the List Invites endpoint in the Claude API's beta organization API, takes six query parameters: `after_id`, `before_id`, `email`, `limit`, `roles[]` and `statuses[]`. None of them is required, so a request with an empty query string is valid. Two are pagination cursors (`after_id` and `before_id`), one sets the page size (`limit`), and three are filters (`email`, `roles[]` and `statuses[]`).